A sysadmin who doubles as the only security person at a small nonprofit wants to know whether his logging would catch a real attack, but he has no budget for a long project and one free afternoon.

Anthropic's Zero Trust for AI agents guide points to Atomic Red Team, an open-source library of small, safe tests. Each test is mapped to a technique in MITRE ATT&CK, the standard vocabulary of attacker techniques that most detection tools use. The method is short: run a handful of the tests, then check which ones the existing logging actually detected. The guide calls this a one-afternoon exercise that produces a concrete coverage map. By evening, the sysadmin knows which of the tested techniques his logs caught and which they missed.